The `claude-api` Agent Skill supplies Claude with reference material for seven SDK languages plus cURL. For Python, TypeScript, C#, Go, Java, PHP and Ruby, it covers three areas: the Messages API SDK, the tool runner (beta) and Claude Managed Agents (beta), Anthropic's hosted surface for stateful agents. Its cURL coverage spans the Messages API and Managed Agents (beta). The tool runner is not applicable to cURL.